The maintainer of an open-source Python command-line tool, which generates database migration scripts with Claude, lets users point it at any endpoint address in a config file. After a release that made scripts stream as they are written, bug reports of rejected requests came only from people who had changed that address.

The release had turned on eager input streaming, which sends tool-input fragments without buffering. In the Python SDK's tool runner (beta), it is set on the decorator:

```python
@beta_tool(eager_input_streaming=True)
```

A custom `base_url` can lead to a proxy or gateway rather than the Claude API itself, and such an intermediary may reject the `eager_input_streaming` field. The rule for the tool follows: whenever `base_url` is customized, leave the field off unless the user confirms that the upstream is the real API. Those users get the buffered default, where each parameter is validated and arrives once fully generated.